**A generated rule rejected without an error code**

A real estate listings company generates Claude's access rule for a mapping vendor from that vendor's endpoint catalog. The generator produces 140 path expressions in a single list, and the request returns `400` with no error code.

The rule is a domain entry in a Bundle, sent through the Claude Tag API, a beta open only to Claude Enterprise organizations. Two size limits produce that response. Each list in `match`, the object that selects requests, must hold 1–100 items. Each path pattern must be 1–1,024 bytes. An empty list falls outside the range too.

Path patterns are RE2 regular expressions, so one prefix such as `^/maps/` can stand in for many paths. A plain Python check on the list named `path_patterns` catches both problems before sending:

```python
assert 1 <= len(path_patterns) <= 100
assert all(1 <= len(p.encode()) <= 1024 for p in path_patterns)
```